The Mintlify connector, which connects Mintlify documentation to Claude, is described in its Claude marketplace listing as "Perfect for" three kinds of work. The first is fixing outdated pages after a product change. The second is reorganizing sections as a product grows. The third is drafting new content alongside the code that the content documents.